An engineering manager wants an internal chatbot that reviews design documents for her teams. Her first draft of its instructions says only "be helpful with documents," and she needs a model for something sharper.

Role prompting on Claude Platform, which means defining Claude's role and personality in the system prompt, gives responses a consistent foundation. Anthropic's example system prompt for an enterprise chatbot shows a compact pattern:

```text
You are AcmeBot, the enterprise-grade AI assistant for AcmeTechCo. Your role:
    - Analyze technical documents (TDDs, PRDs, RFCs)
    - Provide actionable insights for engineering, product, and ops teams
    - Maintain a professional, concise tone
```

Three things happen in these lines. The opening names the persona and the company it serves. The first two bullets list its duties and audience. The last bullet sets the tone. The manager can keep that structure and substitute her own bot name, document types and teams.